A `200` response to a cancellation request in the Snowflake SQL API v2 does not prove that the statement was stopped. Cancelling is best-effort, and the same status code is returned when the cancellation worked and when it did not. This behavior is recorded by the snowflake-api skill in Anthropic's claude-tag-plugins repository for the endpoint `POST /api/v2/statements/{handle}/cancel`.